**Dated tool versions added to the Ruby SDK in mid-2025**

`text_editor_20250429` became supported in the Anthropic Ruby SDK with version 1.2.0 (2025-07-18), and the newer `text_editor_20250728` with version 1.4.0 (2025-08-05). The code-execution-2025-08-26 tool was added in version 1.8.0 (2025-09-02), a release that also introduced input schemas. Support for `web_fetch_20250910` followed in version 1.9.0 (2025-09-10).